**Q: I'm new to Zoom RTMS bots. Which failures does the Zoom plugin's bot example help me debug?**

The RTMS Bot example, `skills/rtms/examples/rtms-bot.md` in the partner-built Zoom plugin in Anthropic's knowledge-work-plugins GitHub repository, has a Troubleshooting section that covers four failure modes. RTMS stands for Real-Time Media Streams, and an RTMS bot is an invisible, read-only service that subscribes to meeting media over WebSockets.

The four problems are:

1. The webhook never arrives, so `waitForRTMSWebhook()` times out.
2. The signaling handshake fails, and the connection closes immediately after it.
3. A keep-alive timeout closes the connection.
4. Reconnections are frequent, and the bot eventually gives up.

Each one is listed with its symptom and a numbered set of checks.